# Problems with production coding agents, compared with what Warp offers

Anthropic's case study of Warp describes two difficulties that teams met when deploying autonomous coding agents into production. The terminal was the natural home for local development work, but it wasn't built for the job. Running agents in the cloud meant stitching together complex infrastructure: environments for agents to run, visibility into agent actions, tools to steer agents, and ways to continue work locally.

On the local side, Warp began in 2024 to evolve its flagship terminal into an agentic development environment. It tuned its own agent, the Warp Agent, for complex coding tasks, and it brought multi-agent workflows and code editing into the terminal itself. On the cloud side, it launched Oz, a cloud agent orchestration platform.

| Need named in the case study | Related Warp capability |
|---|---|
| Environments for agents to run | Customers can self-host Oz, run it on Warp's infrastructure, or mix both. |
| Visibility into agent actions | Teammates with the right permissions can jump into an active Oz session and see what the agent is doing. |
| Tools to steer agents | Those teammates can also steer the agent from within the session. |
| Ways to continue work locally | Coding agents such as Claude Code and Warp Agent run either locally or in the cloud. |

Across both settings, Warp users can start agents from any surface through a CLI, an API or an SDK. A central control plane is where all of the agents are managed.